**Session seems stuck on a tool call and nothing errors.** C#, Claude Managed Agents. The toolset's `DefaultConfig` uses `new BetaManagedAgentsAutoPolicy()`, and my event loop just prints messages.

The call may be waiting for your approval. `BetaManagedAgentsAutoPolicy` is the `auto` permission policy, and under it a tool call can pause until you allow or deny it. Your loop over the session's streamed events is what answers the pause, by sending a confirmation event through the beta events API:

```csharp
var events = client.Beta.Sessions.Events;
Task Send(BetaManagedAgentsEventParams e) => events.Send(session.ID, new() { Events = [e] });
Task Confirm(string id, bool allowed) =>
    Send(new BetaManagedAgentsUserToolConfirmationEventParams { ToolUseID = id, Result = allowed ? "allow" : "deny" });
```

Base the decision on a person or on your own rule. Deny when nobody is watching the run, and never allow every paused call.